**A valid structured outputs request can succeed the second time**

Sometimes a valid Claude API request produces output that misses its JSON schema. Recovery is to drop that response and have your application resend the request; if you use message threads, the resend goes in a new create request. Account for repeated work: any server tools that executed on the first try can execute once more. This retry is the second recovery step for the stop reason `schema_enforcement_failed`, which models later than Claude 5.5 can return.